An operations engineer is pointing Claude's telemetry at a new collector. The address he copied from a colleague's notes ends in a `?` followed by a token, and the admin page rejects it on save. He is puzzled, because the old address has a password in it and has been stored there for months.

The field is the "Telemetry endpoint" setting in Claude for Government, under Config > Compliance and telemetry. Release 2026.09.02.1 made a breaking change so that it refused any address products can't use, such as one with a password or a `?` query. An address saved earlier is checked only when the setting is next changed, which explains why the old one stayed.

He needs to enter an address with no password and no `?` query. Release 2026.09.11.1 later added a stricter check of the host name on save, also marked as breaking.